**The path of a web search in Claude for Government**

Web search in Claude Desktop on Claude for Government travels in two legs. The request first passes through the agency's proxy to the Claude for Government service. The service then makes the onward call to the search provider, and that call originates from inside the FedRAMP High boundary rather than from the user's device.